**Letting people build Claude skills without publishing org-wide**

An organization may want employees to write skills and trade them with colleagues, yet keep users from releasing anything directly to the whole company. Turning Skills, User-created skills and Skill sharing On, with Publishing Off, produces that result in Claude's Organization settings. Users can also pass plugins they made to peers. The strongest skills travel further when a departmental champion reviews them and promotes them into a team plugin. The name of this governance posture is "Guided creation".